# Decision Guide: Choosing a Claude Compliance API Activity Type

The Claude Compliance API endpoint `GET /v1/compliance/activities` accepts activity types in the `activity_types[]` query parameter. Several types have similar names, so start from the question being asked.

| Question | Type to request |
|---|---|
| Was an organization parent search performed? | `org_parent_search_performed` |
| Was an organization parent join proposal created? | `org_parent_join_proposal_created` |
| Did someone initiate single sign-on (SSO) setup? | `org_sso_add_initiated` |
| Was an SSO connection activated? | `org_sso_connection_activated` |
| Was an SSO connection deactivated? | `org_sso_connection_deactivated` |
| Was an SSO connection deleted? | `org_sso_connection_deleted` |
| Was the SCIM-provisioned welcome email switched on or off? | `org_sso_scim_welcome_email_toggled` |

**Search or proposal?** To find the incoming organization, request the proposal type. `org_parent_join_proposal_created` carries `incoming_organization_uuid` and `incoming_organization_id`, both of which are optional and can be null. The search type cannot answer that question, because `org_parent_search_performed` has nothing beyond `type`, `actor`, `id`, `created_at`, `organization_id` and `organization_uuid`.

**One SSO event or the full history?** Beginning setup, activating, deactivating and deleting are four separate types. A filter on `org_sso_add_initiated` alone shows that setup began, not that a connection was activated. Deactivation and deletion are also distinct, so request all four types to follow a connection from start to end.

**Which field gives the welcome email setting?** On `org_sso_scim_welcome_email_toggled`, use the required boolean `enabled` for the state after the toggle. Use `previous_enabled` for the earlier state, and allow for it to be missing or null.